Businesses earning $1 to $20 million in annual profit make up the largest part of the mergers and acquisitions (M&A) market by number of deals, yet they have historically been the least served, according to an Anthropic customer case study. The firm profiled there, which targets this segment, combines bankers and software engineers so that founders selling their companies receive full-service M&A advisory. That firm is OffDeal, an AI-native investment bank in North America.